An end customer without Enterprise Frontier Safeguards (EFS) asks its provider for Claude Opus 5.6 or one of the Claude Fable models on Amazon Bedrock. Creating a user profile without the attestation and sending its ID covers identification, but the provider has one more step at the account level. In every Region where it operates, it must switch its AWS account's retention mode to `aws_review`.